**My impression is that Claude Cowork is a fixed tool that works the same way for every company, with nothing to tailor. Have I got that right?**

That impression is mistaken. Anthropic's article of April 29, 2026 names three means of adapting Claude in Claude Cowork: plugins, skills and commands. With these, Anthropic says, Claude "becomes even more capable and customizable to your work environment." The claim has two parts, since the three features both extend what Claude can do and let you fit it to how you work. Plugins also appear in Anthropic's enterprise deployment guide for Claude Cowork, where department-wide plugins mark the far end of its five-level maturity model for adoption.